# Code review: a `ClientCapabilities` object for MCP 2026-07-28

The client under review speaks Model Context Protocol version 2026-07-28. It supports the MCP Apps (UI) extension, handles tool use during sampling, and has one non-standard feature that its authors call `draftPreview`. The submitted capabilities were:

```json
{
  "experimental": { "draftPreview": true },
  "sampling": {},
  "extensions": { "ui": {} }
}
```

**Comment 1, `experimental`.** This is the field for experimental, non-standard capabilities, so the placement is right. The value is wrong: the type is `{ [key: string]: JSONObject }`, which calls for a JSON object under each key and not a boolean.

**Comment 2, `sampling`.** The empty object under-reports the client. Support for tool use through the `tools` and `toolChoice` parameters is announced by adding a `tools` sub-field. Note that `sampling` is deprecated as of 2026-07-28 (SEP-2577) and remains in the specification for at least twelve months.

**Comment 3, no `context` sub-field.** Leaving it out is correct here, because this client does not support context inclusion through `includeContext`. That declaration is deprecated, and without it servers SHOULD only use `includeContext: "none"` or omit the parameter.

**Comment 4, `extensions`.** The key `ui` is invalid. Extension keys are identifiers that MUST follow the `_meta` key naming rules, and the prefix is mandatory. The MCP Apps identifier is `io.modelcontextprotocol/ui`. The value is the settings object for that extension, where `{}` means support with no settings. This client should list its MIME type there.

Revised version:

```json
{
  "experimental": { "draftPreview": {} },
  "sampling": { "tools": {} },
  "extensions": {
    "io.modelcontextprotocol/ui": {
      "mimeTypes": ["text/html;profile=mcp-app"]
    }
  }
}
```